An MCP App (interactive widget) from a server that Claude Code connects itself can call the tools of its own server in Claude Desktop on 3P 20.3155.0 or later, in a Code session on the device or in WSL. The calls can happen without a click from the user. Claude Code applies its permission rules, the session's permission mode, and the configured hooks to each call, so a call that a rule or the mode allows runs without a prompt. Before Claude Desktop 20.3155.0, the widget can't call tools.